**Q: I'd like to try my linked billing flow the way a customer would see it. Can't I just link the app to my own Claude Console organization?**

You can't link the app to the Claude Console organization that owns it. To test linked billing, which is in beta, from the customer's side, use a second Claude Console organization.

That second organization has to be able to link, which means Anthropic bills it directly. An organization that pays through the AWS, Google Cloud, or Azure marketplace won't work. While your app is in testing, only the test users that you list (up to 10) can link it, each with a monthly limit of $50 or less.